The Configuration Interaction Audit, stage 3 of the attack-surface-analysis skill in the Claude Security plugin for Claude Code, normalizes options to internal state variables. Aliases, negated forms and deprecated names often map several user-facing options onto a single internal flag, and interactions take place between internal variables, so reports map back to the names users see. Claude records six items per option: user-facing names, internal variable, type, default value, validation applied and read sites.